**Review note: the RAG prompt leaves out the retrieved chunk**

This change adds retrieval-augmented generation (RAG), meaning that the application searches a vector database of embedded document chunks for the one closest to the user's question. The search runs, but the prompt submitted for review never uses its result:

```
How many bugs did engineers fix this year?
```

With only the question in the prompt, the report never reaches Claude. The last step of a RAG pipeline has to combine the question with the most relevant chunk. The example in the Claude Academy course on Claude with Google Cloud's Vertex AI gives a pattern to follow:

```
Answer the user's question about the financial document.

<user_question>
How many bugs did engineers fix this year?
</user_question>

<report>
## Section 2: Software Engineering
This division dedicated significant effort to studying various infection vectors in our distributed systems
</report>
```

Requested changes:

- Start with an instruction line. The course example uses "Answer the user's question about the financial document."
- Wrap the user's text in `<user_question>` tags, after the instruction.
- Put the retrieved chunk in `<report>` tags, after the question. In the example, the chunk carries its heading, "## Section 2: Software Engineering", along with its text.
- Fill `<report>` from the search result. The course example holds the software engineering chunk there, and not the report's medical research chunk, because the pipeline found it to be the most relevant context for a software engineering question.

The content of `<report>` should not be hard-coded. Retrieval runs automatically on each submitted query, so the chunk placed in the prompt is whichever one the search finds most relevant to that query.